On Monday a bakery chain's flour-price assistant worked. On Tuesday, with no code change, each call that includes online lookups fails, and the handler that inspects results for error codes never even runs. The log shows a 400 `invalid_request_error` saying web search is not enabled.

That message from Claude's Messages API means an administrator has switched web search off for the whole organization in the Claude Console. The request itself is rejected, so no `web_search_tool_result` block carries an error code for the handler to read. The assistant should catch this failure around the `client.messages.create` call in its Python code.

The fix lies with an administrator, at platform.claude.com/settings/capabilities, the page where web search is disabled and where the domains it searches can be restricted. Web search is enabled for an organization unless someone has disabled it there.